**`harness_paths` vs `harness_sha` in the hill-climb state file: which one am I allowed to fill in?**

Of the two, only `harness_sha` is off limits. Both keys sit in `_state.json`, the file that stores loop state when you iteratively improve a Claude-powered app against an eval with `/claude-api hillclimb`. The `harness_paths` key is a list of the harness files, meaning the scripts that run and grade the eval:

```json
{ "harness_paths": ["eval/run-eval.mjs", "eval/grade.mjs"] }
```

The `harness_sha` value comes from the eval runner, which writes it when it is invoked with `--approve-harness`. Never type, paste or alter that value by hand. If it has to be set, the route is the runner's `--approve-harness` flag.